Snow reports for a ski-trip planner currently come from Messages API calls, and the developer's code adds the same list of resort sites to each call's web search tool. Before porting the planner to Claude Managed Agents, she wonders whether she must rename those fields and keep injecting them every time.

The names stay the same: `allowed_domains` lists the only hosts a tool can reach, and `blocked_domains` lists hosts it cannot reach. The placement changes. In Managed Agents the list is set once on the agent, in the tool's `configs` entry, so the per-request code goes away.

```json
{
  "type": "agent_toolset_20260401",
  "configs": [
    {
      "type": "web_search",
      "name": "web_search",
      "enabled": true,
      "allowed_domains": ["resort-one.example.com", "resort-two.example.com"]
    }
  ]
}
```

`web_search` and `web_fetch` each carry their own list, and one entry takes either `allowed_domains` or `blocked_domains`, never both.